**A conversation at the whiteboard about latency and cache misses**

Two engineers were looking at a tutoring app that calls Claude Haiku 4.5 through the Messages API with extended thinking, a deprecated feature.

"Remind me what this mode is," said the newer one.

"It's a special case of thinking for earlier models. We put a token budget, `budget_tokens`, on each request, and Claude thinks against it before the answer starts. The only reason to need it is a model without adaptive thinking."

"Why do I see thinking when a student asks something trivial?"

"With extended thinking on, Claude Haiku 4.5 thinks at the beginning of every assistant turn, hard question or easy. The thinking blocks, summaries, signatures and billing follow the same rules as any other thinking."

"Our budget is 16,000. Is that too much?"

"That's the starting point for complex tasks. Short ones start around 1,024. More budget means more room to reason, but the gains shrink and the wait grows. Log `usage.output_tokens_details.thinking_tokens` from the responses to see what Claude really spends, then adjust based on the results."

"Then I could score each message and send a small budget for easy ones."

"Not within one conversation. A different budget from one request to the next makes the cached messages miss the prompt cache. Choose the number when the session opens and reuse it on every turn. A vocabulary drill can start near 1,024 and a proof-writing session at 16,000, as long as each session stays on its value."